### Cleaning up host values before they reach a domain list

*I'm writing a small normalizer for the domain filters on my Claude Managed Agents web tools. My input has ports, mixed case, a few IPs and some accented domain names. What has to change?*

Entries in `allowed_domains` and `blocked_domains` for `web_search` and `web_fetch` are hostnames, so handle each case this way:

- Strip the scheme: `https://example.com` becomes `example.com`.
- Strip the port: `example.com:443` becomes `example.com`.
- Remove IP addresses, which are rejected in any form.
- Convert non-ASCII names to their `xn--` Punycode form, the ASCII encoding of such names.

Letter case can stay as it is, because entries are case-insensitive, and a single trailing `/` is ignored. A violation returns a 400 `invalid_request_error` that names the list and the zero-based index, as in `allowed_domains.0: IP addresses are not supported...`.